Restaurant chains that subscribe to a menu-translation service each have a `uprof_` ID saved in the service's database, yet no outgoing request mentions it, so nothing is attributed to any chain.

The user profile ID has to accompany every request for that customer. On the Claude API it travels as the `anthropic-user-profile-id` header. The SDKs and the CLI offer a `user_profile_id` argument, in each SDK's casing. In Python, with `profile_id` holding the saved ID:

```python
message = client.messages.create(
    model="claude-opus-5-6",
    max_tokens=16000,
    messages=[{"role": "user", "content": "Hello"}],
    user_profile_id=profile_id,
)
```

Amazon Bedrock differs: the ID goes in a top-level `user_profile_id` body field, and only on models and endpoints that take it, since elsewhere it can return a 400. The AWS account must first be linked to the organization holding the profiles, and a successful Bedrock response doesn't confirm that the ID matches a profile.